**Q: For our dependency list I have to label each feature as beta or not. Does Managed Agents outcomes need one row per model?**

One row is enough, and the label is beta. Outcomes, the Claude Managed Agents feature that has an agent self-evaluate and iterate until a rubric is met, is in beta on every model. The status belongs to the feature, so your choice of model doesn't change it. A session on `claude-haiku-4-5-20251001`, one on `claude-sonnet-5-6` and one on `claude-fable-5-2` all use outcomes as a beta feature.

It is worth recording the required beta header in the same row: `managed-agents-2026-04-01`.